**Where to set admin rights, connector access, and model access for a role**

A Claude Enterprise custom role covers more than feature capabilities. To control which models the role can use, open the Models tab in the role editor. Access to connectors is set on the Connectors tab, and access to administrative areas is set on the Permissions tab. The editor is reached from Organization settings > Roles by Owners, Primary Owners, and custom roles with the Identity & Access permission set to "Can manage."